**I heard the FiftyOne plugin for Claude is just one skill for browsing datasets. Is that right?**

No. The FiftyOne plugin in the Claude plugin marketplace provides 13 specialized skills, and they go well beyond browsing. The skills connect to the FiftyOne MCP Server and let you do the following through natural language:

- manage datasets
- run model inference
- evaluate predictions
- find duplicates
- visualize embeddings
- develop custom plugins

FiftyOne is Voxel51's open-source platform for datasets and computer vision models. The plugin's listing groups its skills into core data skills, model skills and development skills.